"Deploying multi-agent systems using MCP and A2A with Claude on Vertex AI", an on-demand webinar from Anthropic and Google Cloud, lists four things that viewers will learn. The first is how Model Context Protocol (MCP) and the Agent-to-Agent protocol (A2A) complement each other. The second is how to deploy an MCP server on Google Cloud. The third is how to start building servers and clients from scratch for these standards, and the fourth is how to use advanced implementation patterns for production development.